**What to recreate for a new conversation with a managed agent**

Starting a second, third or hundredth conversation on Claude Managed Agents, Anthropic's hosted runtime for stateful, tool-using agents, does not require redefining the model, prompt and tools or redeclaring the container's packages. Those pieces live in the agent and the environment respectively, and one of each serves many runs. A team that analyzes a fresh sales file, for example, keeps its existing analyst agent and its environment with pandas and plotly preinstalled. The one object made anew per conversation is the session, created in Python with `client.beta.sessions.create`.